Devraj, a recruiter, spends his day in Chrome and keeps switching to another window whenever he wants Claude to take on a multi-step job. He would rather start that work right beside his open tabs.

The Claude in Chrome side panel does this. Claude Cowork, the feature in which Claude executes complex tasks on a user's behalf, runs in that side panel on all paid plans: Pro, Max, Ultra, Team and Enterprise. Opening the panel starts a Cowork session directly, so Devraj opens it and describes his task.

His agency is on an Enterprise plan, which adds a condition. An owner has to enable two things before the side panel offers Cowork: Claude in Chrome, and Cowork in the cloud. Both are needed, so Devraj asks his organization's owner to turn on each one.